To jump directly into one particular Claude Code session from another app, a shortcut or a web page, put that session's ID in a link to the Claude mobile app. On iOS and Android alike, an ID that isn't known leaves the person on the session list, and an account without Claude Code access can't use the link at all. The form is `claude://code/{session-id}`, with the real ID written where `{session-id}` stands.